A junior developer writes a parser for fetching one Zoom board and assumes, from the tool's singular name, that a single object will come back. The Zoom plugin for Claude, a partner-built plugin in the anthropics/knowledge-work-plugins repository, warns against that assumption in its Whiteboard MCP reference. The Zoom Whiteboard MCP tool `get_a_whiteboard` returned a list-style payload containing the matched whiteboard rather than an obviously single-object payload.

The reference's advice is to parse the response shape actually received from the live server instead of assuming that the tool name implies a unique-object response. For the developer, that means calling `get_a_whiteboard`, looking at the structure that arrives, and writing the parser against it. If the payload is list-style, as it was when observed, the code takes the matched whiteboard from inside the list.